# A planning conversation about deploying Claude Managed Agents

*Two engineers are sketching how a Claude Managed Agents project moves from a laptop to an automated pipeline.*

**Priya:** We haven't settled on a platform. What are the choices?

**Marcus:** The Claude API, Amazon Bedrock, Claude Platform on AWS, or Claude Models on Google Cloud (Anthropic managed). Managed Agents is in beta on all four.

**Priya:** And where does the agent's work physically happen?

**Marcus:** The environment answers that. An environment is the configuration for where sessions run, and a session is a running instance of the agent doing a specific task. We can use an Anthropic-managed cloud sandbox, or we can self-host a sandbox on our own infrastructure.

**Priya:** What happens to a session's transcript once the task is done?

**Marcus:** It stays until we delete it, since sessions are stateful resources.

**Priya:** So zero data retention doesn't cover this product?

**Marcus:** Managed Agents isn't eligible for ZDR, with a single exception: self-hosted Managed Agents under Legacy ZDR.

**Priya:** Say we go with the Claude API. How do we authenticate while we're prototyping?

**Marcus:** We sign in with Anthropic's `ant` CLI, which is the recommended method for local development.

**Priya:** Does the CI job use the same method?

**Marcus:** No. Code that runs in CI, or on a server with an identity provider, should use Workload Identity Federation instead. I'll list that as a separate setup task from the laptop sign-in.